# Worked example: which model does a Claude Code session end up on?

Dana runs two Claude Code sessions and updates the CLI during May 2026. The steps trace how her model choice behaved.

**On 2.1.143 (May 15, 2026).** Dana launches session A with `--fallback-model` and `--mcp-config`, then types `/bg` to move it to the background. This release made `/bg` and `←`-detach preserve `--fallback-model`, so on overload her worker degraded to the fallback and avoided a hard failure. `/bg` also retained `--mcp-config`, `--settings`, `--add-dir`, `--plugin-dir` and `--strict-mcp-config`, which kept MCP servers and settings in place across a respawn.

**On 2.1.144 (May 19, 2026).** In session B she picks another model with `/model`. At this version the pick affected the current session only, and pressing `d` in the picker would have made it the default for new sessions. She then opens `/resume`, where background sessions from `claude --bg` or agent view were listed next to interactive ones with a `bg` marker. A resumed session stayed on its own model and ignored B's selection. Directories added by `/add-dir` also survived `/bg` and `←`-detach from this version on.

To look at usage credits she types `/extra-usage` out of habit. It still worked, although 2.1.144 had renamed the command `/usage-credits` and replaced the wording "extra usage" with "usage credits" across the CLI.

**On 2.1.153 (May 28, 2026).** The picker's default flipped. `/model` saved her selection as the default for new sessions, and the `d` action gave way to `s`, which switched models for the current session only.